**Review comments: Docker Compose runbook for a Claude Enterprise MCP tunnel**

A teammate submitted this draft for deploying release 3.0.0 (December 15, 2026) of the tunnel stack, the software that runs an MCP tunnel in Claude Enterprise:

```text
Runbook: MCP tunnel, Docker Compose
1. Images: tunnel-gateway v1.0.0, tunnel-client v0.4.9
2. Deploy on the arm64 Linux host
3. Record the release in the team wiki
```

**Line 1: add the digests.** The versions are correct, but a Docker Compose deployment is matched to its release by image digest, the `sha256:` value of each image. Release 3.0.0 shipped these:

```text
tunnel-gateway  v1.0.0  sha256:c146ff0fe686494319ef97252d598165e0ae04f75ab0be15b1639bb4db176593
tunnel-client   v0.4.9  sha256:c2c8d7e0b49f5cd892d76e9912d87a7c543d929425637d7d2fa7a57d1444f94b
```

Please label them too: `tunnel-gateway` is the proxy image and `tunnel-client` is the tunnel client image.

**Between lines 1 and 2: a step is missing.** The release should be verified before it is deployed. Verification works the same way on Docker Compose as on Helm, so the wording can be shared with the Kubernetes team's runbook.

**Line 2: approved.** Both images in release 3.0.0 were published for `linux/arm64` as well as `linux/amd64`, so this host's architecture is covered.

**Line 3: say where to check.** A wiki entry can fall out of date after an upgrade. Add a sentence telling the on-call engineer to open the `.env` file in the deployment directory and read the image digests there, since those digests identify the release of a Compose deployment.